**From first message to graded results: the order of events in launch-your-agent**

The launch-your-agent skill guides a founder from conversation to a tested agent on Claude Managed Agents. Its interview has eight question clusters that run iteratively, so the path varies, but several steps have a set order.

**Opening.** Claude is told to give a couple of warm sentences and 2–3 archetype examples before Q1, the question about what the founder wants to build. No boundaries block or process talk appears here.

**Early conversation.** Since a founder's story usually answers 2–4 clusters at once, only open items are asked. Enumerable choices go through AskUserQuestion with concrete options, and open-ended questions are limited to one per turn.

**After the job is understood.** A step named "Outcome & evals" covers Q2, what "done" looks like, and Q2b, what evidence exists. Q2 produces the Outcome's `description`, a markdown rubric of 3–6 independently gradeable criteria, and `max_iterations`. If a known-good past example exists, the rubric is derived from it.

**First run.** When the founder has 2–5 real cases with known-good results, called a golden set, one becomes the v0 kickoff input. The Outcome grader scores the session and stores a verdict such as `satisfied` or `needs_revision`, with an explanation, in `outcome_evaluations[]`.

**After case 1 passes.** The held-back cases run as further sessions, one per case on the same pinned agent `version`, and are compared with what the founder really did. Session `usage` shows cost per case. No separate eval product is involved, and 2–4 held-back cases count as plenty for v0.

**Record keeping.** The build sheet, which defines the configuration, notes the location of the cases, the session IDs of eval runs, and each case's verdict.